A task that depends on running a program with a graphical user interface falls outside what Claude's shell session can do. That session is command-line only, so commands such as `df -h && free -m` or `npm install && npm run build` fit, while GUI applications do not. This limit belongs to the bash tool, the Claude API client tool whose commands are executed by the developer's application.